The option to give an Amazon S3 bucket a different encryption key under Enterprise Frontier Safeguards (beta) on Claude Platform depends on who built its IAM roles. Roles made with your own tooling have documented steps for switching the customer-owned storage bucket to a new key. If the roles came from Anthropic's CloudFormation template or from its Terraform file, they were set up around one key, and changing to a second key isn't supported with either of them.